# Four wrong assumptions about local session transcripts

Developers new to the Compliance API's local session messages endpoint often carry over habits from other APIs. The endpoint returns transcripts of sessions on users' machines, for Claude Enterprise organizations only, and some product coverage is in beta.

**"Sorting by `created_at` gives the conversation order."** It can scramble it. All messages rebuilt from one inference call share that call's timestamp, so neighbors often tie. Keep the order the endpoint returned. To recognize a message across fetches, use its `id`, which is stable while the turn is retained.

**"Every assistant message names a model."** Only assistant turns captured from the Claude API do. The `model` field is `null` on user messages, and also on assistant messages whose `provenance` (the field describing how content was captured) is set. No model produced client-asserted history or synthetic markers, and the serving model is unknown for unavailable content.

**"`not_captured` proves nothing was stored."** That reason on a `content_unavailable` message says only that no content is available for the turn. Content that Anthropic's data-handling policies withhold, including single turns inside an otherwise captured session, is reported the same way. An unusable customer-managed key is the one exception: it produces 503 Service Unavailable. For that reason the reserved `cmek_key_revoked` value is not returned today, although parsers should still accept it.

**"A 429 means we exceeded our rate limit."** On a very large session, a 429 whose `error.details.error_code` is `transcript_read_server_busy` does not mean that. Pause for the number of seconds in the `retry-after` header and send the request again unchanged, including any `page` value. The other large-session error, a 400 saying the page is too large to read, is the opposite case and should not be retried.